**Our Google Cloud admin asked what to grant and turn on so self-hosted Claude Managed Agents can use Claude. What do I tell her?**

For a server with `inference.provider` set to `vertex`, which means Claude Models on Google Cloud (Google managed), ask for three things on the project:

* The `aiplatform.googleapis.com` API is enabled.
* The Claude models that you use are enabled.
* The server's identity holds the `roles/aiplatform.user` role.

She will need to know which identity that is. The server uses Google Application Default Credentials, so it is either the identity in the file that `GOOGLE_APPLICATION_CREDENTIALS` names or the service account that Compute Engine, Cloud Run, or GKE attaches.